**I assumed Cursor only runs its own in-house models. Isn't that right?**

No. Cursor is an AI coding agent for building professional software, and it supports every major frontier model alongside Cursor's own. Anthropic's July 2026 customer story about Cursor and Claude Fable 5 says this breadth makes the company an unusually neutral judge of how each model actually performs. The scorecard comparing those models is maintained by Nate Schmidt, a Cursor engineer who works on evals and model behavior.